A developer who ships a desktop-only MCP client and wants to identify it by URL has to put something on the web: a static JSON file with the client's metadata, reachable over HTTPS. The cost should be small, since most known clients already run a site for promotion or downloads and hosting a static file takes little work. This hosting step is the client implementation burden, felt most by local clients, that SEP-991 identifies. That Model Context Protocol proposal, created on 2025-07-07, introduced OAuth Client ID Metadata Documents as a registration option.